**Budget's tight. Is the baseline-only run in a Claude API latency search worth paying for if all it gives me is a noise figure?**

It gives you more than that. The baseline run, meaning your current setup alone, run twice side by side on the same tasks, does three jobs in a measured latency search, where many speed changes are weighed on an eval.

It measures the noise in seconds and in quality. It feeds the price estimates for the plan. And it feeds the eval check, the step where you examine the eval itself before relying on it to compare changes. That check comes before every search, so plan on it each time, including for a workload you have searched before.